**Reading one task or the whole list**

For a snapshot of every task in the current list, Claude in a TypeScript Agent SDK session calls `TaskList` with the input `{}`. For the complete details of a single task, it passes that task's ID to `TaskGet`:

```json
{ "taskId": "<task-id>" }
```

A `null` result from `TaskGet` means the ID was not found. In SDK v0.3.268 and later, these tools need an opt-in unless the model is Claude Opus 4.7, Claude Sonnet 4.6, Claude Haiku 4.5 or an earlier model.